**`tool_choice` in two versions of a Claude agentic loop**

`tool_choice` is a Claude Messages API request parameter, and Anthropic's Python calendar-agent examples for `claude-opus-5-6` treat it in two ways. The loop that reads just the first `tool_use` block (a request to run a tool) from each response sets it on the initial call and on every call inside the loop. The version built for parallel tool calls leaves the parameter out and processes all `tool_use` blocks it finds.

```python
# Loop that handles only the first tool_use block
response = client.messages.create(
    model="claude-opus-5-6",
    max_tokens=1024,
    tools=tools,
    tool_choice={"type": "auto", "disable_parallel_tool_use": True},
    messages=messages,
)
```